A Claude Code plugin can hold mods, settings hooks, skills, and MCP servers all at once. Mods are JavaScript or TypeScript functions called in Claude Code's process, settings hooks run a shell command, HTTP request, or prompt on a lifecycle event, skills are `SKILL.md` instruction files, and MCP servers give Claude tools. A mod can therefore ship in the same plugin as a skill and an MCP server.